Signing a request to Claude Platform on AWS with SigV4 requires a service name, and writing an IAM policy for it requires an action prefix. One string serves both purposes: `aws-external-anthropic`. Action names attach to it after a colon, in the form `aws-external-anthropic:<Action>`, as in `aws-external-anthropic:CreateInference`. Using ordinary AWS IAM policy syntax, an administrator allows or denies these actions for particular workspaces.